A deal partner is doing annual planning for two companies that both have messy records. One will be sold in about a year, and the other has three years to go. He asks whether both should start the same groundwork before trying AI.

According to the ai-readiness skill in the private-equity plugin of Anthropic's financial-services repository, hold period (the time left before exit) drives urgency. A company 3 years from exit can afford a foundational data project. A company 12 months from exit needs something that shows up in the LTM (last twelve months) EBITDA for the CIM (confidential information memorandum), or the project should be skipped.

Because the answer differs by company, the skill has Claude ask up front for the hold period remaining at each one when the materials don't make it obvious, noting that AI payback matters less 12 months from exit.